The skill `rtl-chat` comes with Rtl Chat Fixer, a plugin in the Claude marketplace. According to the plugin's listing, the skill ensures that Claude's chat responses are properly formatted for right-to-left (RTL) text in Hebrew, Arabic, Persian (Farsi), Urdu and other RTL languages. The listing singles out one case in particular: RTL text mixed with English or other left-to-right (LTR) content.